**Q: We set `syncClaudeAiPlugins` to `false` in Claude Code's managed settings. Required plugins are exempt, so their hooks still load in Claude Desktop's Code sessions, right?**

No, required plugins aren't exempt. Claude Desktop v7.37095.0 (2026-11-24) changed Code sessions where `syncClaudeAiSkills` or `syncClaudeAiPlugins` is `false` in Claude Code's managed settings. Those sessions usually start without the skills or plugins that the key syncs, and that includes required plugins and their hooks.

If you count on a hook from a required plugin that `syncClaudeAiPlugins` syncs, expect it to be missing while the key is `false`. The release notes said "usually", so don't treat the absence as guaranteed in every session either. Third-party deployments of Claude Desktop don't get this synced content.